**OK to borrow another team's bucket for a quick EFS trial?**

*They plan to connect it to their own Claude Console organization next quarter. I'd just detach it when we're done.*

Pick a different bucket. With Enterprise Frontier Safeguards (EFS, in beta on Claude Platform), a customer-owned storage bucket becomes tied to your organization once a workspace uses it. Treat that tie as permanent, and don't plan on undoing it after a trial.

Choose a bucket that can stay with this organization. Add it on the Data retention page of the Claude Console with **Organization** selected, wait for **Test setup** to pass, and confirm it's the right bucket before you save it on the workspace.